The `/one-pager` command's layout template, in the Investment Banking plugin of Anthropic's anthropics/financial-services repository, sketches the lower half of a company strip profile. Its Key Financials table has rows for revenue, EBITDA, margin and EV/EBITDA, and two fiscal-year columns labeled FY24 and FY25E, the second being an estimate. The Stock Performance / Ownership quadrant shows a one-year stock chart and a list of top shareholders, each with a percentage.